The plan for moving an Anthropic Terraform provider resource out of beta, to the type without `beta_`, should have nothing to add, change, or destroy. Check that, then apply it before any other change. The one exception is a resource with a value that the configuration marks as sensitive, which plans an update that changes nothing. Terraform doesn't carry `sensitive` marks across a change of type, so until you apply the move, a plan that changes or destroys the resource shows the old value.